# How to Send a Message and Print the Reply from a Managed Agents Session in Rust

This guide assumes a `client` from Anthropic's Rust SDK and a Managed Agents `session` that already exists. The methods are beta: they sit under `client.beta()` and add the beta header on their own. Among the cloud platform clients, only `platforms::aws` and `platforms::google_cloud` have them.

**1. Get the events handle.** `client.beta().sessions().events()` returns the object that sends and streams events. Its types are in `anthropic::types::beta::sessions::events`. `BetaManagedAgentsStreamSessionEvents` describes what you receive, and `BetaManagedAgentsEventParams` builds what you send.

**2. Open the stream before sending.** Only events that occur after the stream opens are delivered on it.

**3. Send the message.** Build it with `user_message` and wrap it in `EventSendParams` along with the session ID.

**4. Read and print.** Each `AgentMessage` event has a `content` list, and its `Text` blocks hold the agent's words in `text`.

```rust
use anthropic::types::beta::sessions::events::{
    BetaManagedAgentsAgentMessageContentBlock as Block,
    BetaManagedAgentsEventParams as UserEvent,
    BetaManagedAgentsStreamSessionEvents as Event, EventSendParams,
};

let events = client.beta().sessions().events();
let mut stream = events.stream(&session.id).await?;
let event = UserEvent::user_message("Write a script that prints the first 20 primes");
events.send(EventSendParams::builder().session_id(&session.id).events([event]).build()).await?;

while let Some(event) = stream.try_next().await? {
    match event {
        Event::AgentMessage(message) => {
            for block in message.content {
                if let Block::Text(block) = block {
                    println!("{}", block.text);
                }
            }
        }
        Event::SessionStatusIdle(idle) if idle.stop_reason.kind() != "requires_action" => break,
        Event::SessionStatusTerminated(_) => break,
        _ => {}
    }
}
```

This minimal loop has no arms for tool calls. An agent whose calls can pause for approval, or that has custom tools, needs those arms added.